# Change request: refresh the Terraform file for `acme-claude-retention`

**System:** Google Cloud Storage bucket set up for customer-owned storage under Enterprise Frontier Safeguards (beta), plus its External Storage, the record Anthropic keeps of the bucket.

**Reason:** **Test setup** in the Claude Console reports that the bucket comes from an earlier setup template.

**Steps**

1. Add any new Anthropic accounts to each place where we listed them.
2. In the Console, click **Finish setup**, enter the project ID, and download the file over the old copy in our existing folder.
3. Run `terraform init`, followed by our apply command with unchanged values.
4. Wait 10 minutes.
5. Verify, as described below.

**Abort conditions**

- The plan fails, or would destroy or replace anything: answer `no` and contact our Anthropic account team.
- Terraform prints "Instance cannot be destroyed." or "organization_id differs from the value that Terraform's state keeps": pass the values from the first apply. Should that apply's `organization_id` prove wrong, change nothing and contact the account team.
- A grant "is tainted, so must be replaced.": never apply that plan. A grant present in Google Cloud gets `terraform untaint` with its address. An absent one gets `terraform state rm` with its address and a new apply.

**Verification:** Click **Test setup**, or send the same bodiless request through the Admin API with the Python SDK:

```python
import anthropic

client = anthropic.Anthropic()

storage = client.beta.organization.external_storage.activate(
    "estrg_01SDCCSbTxrXDpWc1phhtcfK"
)

print(f"status: {storage.status.type}")
```

Success is the status `available`. On `storage_verification_failed`, fix what the failed checks name and resend, leaving 10 minutes after any further apply. If a check's `message` asks for new External Storage, activate that new record.